An admin of a linked Claude Console organization (one beneath a Claude Enterprise parent) opens `platform.claude.com/data-controls/compliance` and finds that the **Compliance API** toggle is on and will not move. The organization's activity is being recorded, yet this has not spread to the parent or to sibling organizations. The admin has no self-service way to switch it off. This state follows from the organization having accepted the Enterprise Frontier Safeguards (EFS) and Enterprise Data Controls terms.